**Q: For an audit trail, can I log each processed `user.tool_confirmation` event in a Claude Managed Agents session as "approved by a person"?**

No, that label can be false. In Claude Managed Agents (beta), `user.tool_confirmation` is the event a client sends to allow or deny a tool call that is waiting for approval. A processed event shows only that some credentialed sender answered, and that sender may not be human. Any script that can use an API key, a Claude API access token or a self-hosted worker's cloud credentials can send the same event and approve its own call:

```python
{"type": "user.tool_confirmation", "tool_use_id": event.id, "result": "allow"}
```

Keep all three kinds of credentials out of the script's reach. If you can't, record your user's answer before you send it, and trust that record instead.